**Questions and answers: Claude at Morgan Stanley Fund Services**

*What does Morgan Stanley Fund Services do?*
Morgan Stanley Fund Services (MSFS) runs critical operations for hedge funds. It keeps their books and records, calculates what their funds are worth, and serves their investors. Anthropic's article of December 18, 2026 gave its size as more than 350 hedge fund clients globally, with assets under administration of nearly $1 trillion.

*Why does the business want agents?*
Greater complexity in a hedge fund typically means more manual work for its administrator. Rules and exceptions that are specific to each client also add steps to the workflows teams go through every day. MSFS is using agents to take on that work and to serve clients faster as they grow.

*What can the agents help with?*
Claude-powered agents can help handle client-specific rules, investigate exceptions, and work through complex processes.

*Which model is used, and where?*
As of December 18, 2026, MSFS was embedding agents powered by Claude Opus 5.5 in five areas: daily reconciliations, monthly net asset value (NAV) processes, investor servicing, financial reporting, and tax.

*What does MSFS leadership expect?*
Chief Executive Officer Jessica Zoob said that AI agents have the potential to fundamentally change the economics of fund administration. Historically, she said, each new client and each layer of complexity brought more manual work. She continued: "With Claude, we can start to break that link—absorbing complexity into our workflows so we can grow with our clients and serve them better and faster."